A flower-delivery service runs an MCP server for live orders at `https://tools.example.com/orders/mcp` and another for history at `https://tools.example.com/orders-archive/mcp`. One OAuth authorization server protects both. The developer enters the prefix `https://tools.example.com/orders` and expects it to cover the pair.

In self-hosted Claude Managed Agents, that prefix belongs in the `urls` field of an `agent_identity.wag.authorization_servers` entry, the setting behind workload authorization grants. The field is required and holds the URL prefixes of the MCP servers that the authorization server protects.

A prefix matches whole path segments, and only on the same scheme, host, and port. The segment `orders` therefore covers the live-orders server but not `orders-archive`. An `http` address or a different port, such as `8443`, wouldn't match either.

The developer has two fixes: list `https://tools.example.com/orders-archive` as a second prefix, or use `https://tools.example.com`, since a prefix with no path covers every path.